Several pieces of team guidance seem absent from reviews, and Nadia, a platform engineer, wants evidence before guessing at causes.

For Claude Code's Code Review, the place to look is the check run on the pull request, which carries a message about skipped include lines from the root `REVIEW.md`. A skill line, such as `@.claude/skills/api-review/SKILL.md`, is counted there when Code Review skips it for one of these reasons:

* `SKILL.md` isn't a regular text file, or its path holds a symbolic link
* it exceeds 30,000 bytes
* `REVIEW.md` has more than eight skill lines
* the line is in a code fence or below an unclosed HTML comment or block

A skill path that matches no file is also skipped and counted, unlike an unmatched file name at the repository root. The message appears only when the review applies `REVIEW.md` from a protected branch.